**Decision guide: two minutes or fifteen for corporate-legal setup**

A new user of the corporate-legal plugin, from Anthropic's claude-for-legal repository, chooses between two versions of its setup interview. The choice matters because every command in the plugin reads the configuration that the interview writes.

**Choose quick setup if working defaults will do for now.** In 2 minutes it records your role, practice setting and jurisdiction, plus the modules you select among M&A, board, public and entity management. Materiality thresholds, issues-memo format, board-minutes format and disclosure-schedule format are filled with working defaults.

**Choose full setup if you want your own standards recorded.** The 15-minute path adds your real materiality thresholds, your entity list and compliance cadence, your deal-team briefing cadence and your escalation matrix. It also draws your house consent and minutes formats from seed documents, meaning samples that you provide.

**Weigh the effect on output.** The cold-start-interview skill cautions that a generic configuration produces generic results, down to a default consent style and a default closing-checklist structure. It says that specific answers, such as your actual materiality cuts, resolution language and house format, make outputs look more like your own work.

**Consider what is already written.** Retyping is not the expected route. For material that probably exists somewhere, such as an escalation matrix, playbook, style guide, handbook, company description, jurisdiction list or matter portfolio, the skill directs Claude to ask first for a link or paste. Its standard wording is "Paste a link or a doc, or give me the short version."

**If you start quick, you can upgrade later** by running `/corporate-legal:cold-start-interview --full` at any time.